# Decision guide: S3, Redis or Postgres for a Claude Agent SDK `SessionStore` (TypeScript)

A `SessionStore` keeps Claude Agent SDK session transcripts in an external backend. The repository anthropics/claude-agent-sdk-typescript supplies a reference adapter for each of S3, Redis and Postgres in `examples/session-stores/`.

**Can you own the code?** This question comes first for all three. None is published to npm or shipped in `@anthropic-ai/claude-agent-sdk`, the repository's CI does not build or test them, and they are not maintained as production code.

**S3 asks for permissions and clock discipline.**

- Grant `s3:PutObject`, `s3:GetObject`, `s3:ListBucket` and `s3:DeleteObject` on the bucket or prefix.
- Transcripts are stored as part files, ordered by the client-side wall clock. With multiple writer instances and skew above 1 second, `load()` may return entries out of order, so plan for NTP or a single writer per session.
- Sessions with more than 1000 part files paginate correctly, but `load()` latency grows linearly. Periodic compaction is worth considering.
- Lifecycle policies are the suggested route to retention.

**Redis asks for control over server configuration.**

- Set `maxmemory-policy noeviction` or use a dedicated DB, because eviction silently drops session data.
- With Redis Cluster, apply `{...}` hash tags so that keys with the same `{projectKey}:{sessionId}` prefix hash to the same slot.

**Postgres asks for connection and cleanup planning.**

- Size the `pg.Pool` for expected concurrent sessions, and do not share it with request-handler code that holds connections.
- Schedule a retention job, since the table grows unbounded.